With a staff session coming up on Thursday, elementary librarian Priya planned to grab the participant handout from Claude Academy and send it straight to her colleagues without opening it. She had already read her slides and figured that was preparation enough.

The learner workbook in the AI Fluency for pK-12 Train the Trainer course comes with a suggested order of use, and downloading is the second step. The trainer should try the workbook themselves first. Priya therefore works through it on its Claude Academy page, completing the warm-up reflection, the core 4D activities, the delegation matrix and the closing commitment as a participant would. After that, she downloads the workbook for the colleagues she will train.